Confirming that an agent really opened a skill's `SKILL.md` comes down to inspecting its `read` tool calls. In the Claude Managed Agents beta, each such call is an event with `ev.type == "agent.tool_use"` and `ev.name == "read"`, and the path sits at `ev.input.get("file_path")`. The Python SDK call that supplies those events for a created `session` is `client.beta.sessions.events.list`, used below with `limit=1000`.

```python
BETAS = ["managed-agents-2026-04-01"]

for ev in client.beta.sessions.events.list(session.id, limit=1000, betas=BETAS):
    if ev.type == "agent.tool_use" and ev.name == "read":
        print(ev.input.get("file_path"))
```